**Python SDK, parse helper, web search turned on. Safe combo?**

Not for that request. The parse helpers for structured outputs in Claude's Python and TypeScript SDKs read the first `text` block of the response. Once a server tool such as web search is involved, that first block can be text or JSON Claude wrote around the tool call, while the JSON you want sits in the last `text` block.

Switch the call to `client.messages.create()`, keep your schema in `output_config.format`, and then:

1. Check the stop reason, because a refusal or the token limit can end a response early.
2. Select the last block of type `text`.
3. Parse the JSON from that block yourself.

This advice concerns requests that combine JSON outputs with server tools.